Unreadable managed settings keep Claude Code prompting for, or denying, critical-path removals in `bypassPermissions` mode. If the failure is neither a Windows registry query nor server-managed settings failing to load, the person who manages the failing settings source needs to repair it. Until Claude Code has read those sources successfully, `CLAUDE_CODE_EVEN_MORE_DANGEROUSLY_SKIP_PERMISSIONS` stays without effect. That variable requires v2.1.311 or later, lets commands such as `rm -rf ~` run without asking, and is intended only for isolated environments whose contents are expendable.